A parking-permit office wants renewals keyed into its web portal automatically. The contractor on the job has opened a spreadsheet to design one function per browser move, each with its own description and parameter list.

That design work is already done on Claude Platform. The browser use tool is a client toolset, meaning a single entry in the Messages API `tools` array that declares a fixed set of member tools. Anthropic defines each member's name, description and input schema. The computer use tool, `computer_toolset_20260801`, is built the same way. Neither type needs a beta header.

```json
{ "type": "browser_toolset_20260801" }
```

The contractor's remaining job is execution. Claude asks for a member through a `tool_use` block, and the contractor's application runs every call, because client tools do not run on Anthropic's infrastructure.